**Q: I've built models for years and like zeros shown as dashes. Does the claude-agent-sdk-demos xlsx skill do that, and what about percents and multiples?**

It does. For financial models, the Excel demo's `xlsx` skill requires all zeros to display as "-", and that includes zero percentages. The dash comes from number formatting, and the skill's example format is:

```
$#,##0;($#,##0);-
```

Percentages default to the `0.0%` format, which shows one decimal place. Valuation multiples are formatted as `0.0x`, with EV/EBITDA and P/E given as examples. As with the skill's other guidelines, an existing template's conventions take priority when Claude is modifying one.